**Which Claude Tag API request fits each channel task**

Five tasks cover a Slack channel's life in Claude Tag, and each has its own request in the beta Claude Tag API for Claude Enterprise organizations. Setting a channel up uses `POST /slack_channels`. Finding one channel, or listing a workspace's channels, uses `GET /slack_channels`. Reading its settings is `GET /slack_channels/{id}`, while changing them is `POST /slack_channels/{id}`. Removing it, an action you can't reverse, is `DELETE /slack_channels/{id}`. Prefix all five with `https://api.anthropic.com/v1/organizations/claude_tag`.